A reconciliation specialist sees "EVM" next to many addresses in an exported workbook and expected to see Ethereum or Polygon. The label comes from the `tres-export-3rd-party-contacts` skill in the TRES Finance plugin. The TRES query `accountTxsSummary` returns no network field, so the skill infers the network from the format of each address, and it describes this as a best-effort heuristic. An address that starts with `0x` and is 42 characters of hex is marked "EVM". That label is broad on purpose: the address by itself cannot reveal whether it is used on Ethereum, Polygon, Arbitrum, Base, Avalanche, BSC or some other EVM-compatible chain. Addresses that fit none of the skill's patterns are marked "Unknown". The specialist should read the Network column as an inference from address format.